Tomasz, a postdoc in structural biology, retypes the same summary of his project every time he opens a conversation with Claude. He scans journal alerts by hand on Monday mornings, and when a new model is announced he has no idea whether switching would help him.

Working through AI Fluency for Scientists, a beta course on Claude Academy, would leave him with three things he built himself. The first is a workspace where Claude already knows his research, so he can stop explaining it. The second is an agent that finds the new papers in his field and reports to him every week. The third is a benchmark of five tasks that shows whether a new model is better at his own work.